**Q: What numbers has Spotify shared on the payoff from AI coding tools?**

Niklas Gustavsson, Spotify's Chief Architect and VP of Engineering, gave two figures when Anthropic's Boris Cherny asked about return on investment (ROI) in their Office Hours interview. The first was a "75% plus improvement" in pull request (PR) frequency, which he said Spotify could directly attribute to AI tooling. The second was the share of AI-written work: he thought that by then 73% of Spotify's PRs were directly attributed as AI-authored. Gustavsson described measuring ROI as relatively easy on metrics like these, with very clear signals. He added that Spotify also wanted to connect them to user value and revenue.